# Asking Claude for work through GitLab comments

Claude Code GitLab CI/CD is a beta integration, maintained by GitLab, that runs Claude Code inside CI/CD jobs and returns the results through merge requests (MRs). One common trigger is a comment that mentions `@claude`. Such mention-driven triggers are optional. They rely on an event listener that receives the project's "Comments (notes)" webhook and calls the pipeline trigger API when a comment contains `@claude`.

Three kinds of request show the range of the integration. The first turns an issue into an MR and is posted as an issue comment:

```text
@claude implement this feature based on the issue description
```

Claude studies the issue and the codebase, writes its changes in a branch, and opens an MR for review.

The second belongs in an MR discussion, where a developer wants help with an implementation:

```text
@claude suggest a concrete approach to cache the results of this API call
```

Here Claude proposes changes, adds code with suitable caching, and updates the existing MR.

The third is a bug fix, which can be requested from either an issue or an MR comment:

```text
@claude fix the TypeError in the user dashboard component
```

Claude finds the bug and implements a fix. It then either updates the branch or opens a new MR.

These jobs are not tied to the Claude API. An enterprise can run Claude Code entirely on its own cloud infrastructure, through Amazon Bedrock or Google Cloud's Agent Platform, and its developers keep the same experience.